Rashid, who owns a mobile car-detailing service, has a list of chores he dislikes: invoices, reminder messages, a monthly sales report. He has been ranking them by how much they annoy him, which tells him little about which ones suit AI.

The automation audit in Claude Academy's AI Fluency for Small Businesses course has the learner note four things for each repetitive task. The first is how often it occurs: daily, weekly or monthly. The second is how long it takes each time. The third is whether the response or process is mostly standardized or varies significantly case to case. The fourth is the consequence if the task is done imperfectly. Rashid can put those four notes beside every chore and use them when he sorts his tasks into categories.